# Review notes: commands and reads that Claude Code flagged

These notes go through four actions from a set of Claude Code sessions. Each produced a message, and each note gives the change to request from Claude.

**1. A bare `cat`**

```bash
cat
```

Claude Code says that the command `has nothing to read, so it could wait forever`. Two changes are acceptable: Claude removes the command, or Claude gives it input.

**2. A `kill` or `pkill` that returns `is systemd --user`**

When either command comes back with a message containing that text, change how the target is identified. Ask Claude to use the process ID of the process that you want stopped.

**3. A PowerShell variable name**

The message says the variable is `read-only in PowerShell in any letter case`. A proposed fix that merely changes the capitalization should be rejected, since the name is read-only whichever case is used. Request a different variable name.

**4. An image read**

Claude Code refuses two kinds of input when reading an image. A file larger than 128MB produces:

```text
File is too large to read as an image (the limit is 128MB)
```

A path that refers to a pipe or a device produces:

```text
Cannot read this as an image: <path> is a pipe or a device
```

Before asking Claude to look at an image, check that the path is neither a pipe nor a device and that the file doesn't exceed 128MB.